**Reading the JSON-RPC exchange between the MCP Inspector and a server**

Debugging an MCP server often means checking which response answered which request. The MCP Inspector web client offers a message-level transcript for that: responses sit with the requests that they answer, notifications are placed inline among them, errors from the spec are displayed according to class, and the rounds of an MRTR exchange are collected into a single conversation. Expanding an entry shows the full JSON-RPC exchange. This view is the Protocol tab, while HTTP details are on Network and a stdio server's `stderr` is on Console.